**Uploading a file for a Zoom Docs import or attachment**

A file upload meant for a docs import or for attachments is created through a single endpoint of the Zoom Docs API, whose path joins its two words with an underscore:

```
POST https://api.zoom.us/v2/docs/file_uploads
```

The endpoint inventory in the Zoom plugin from Anthropic's knowledge-work-plugins repository counts exactly one operation in its File Uploads group, and this POST request is that operation. Its operation ID is `Uploadfilefordocsimportorattachments`.